**A header error after upgrading the Anthropic Python SDK to v1**

A request that attaches a computed value, such as a signature, through `extra_headers` may have run fine on `0.x` and now fail with an error on version 1 of the Anthropic Python SDK. Check whether that value is `bytes`. Earlier releases let `bytes` header values through even though the annotations disallowed them, and v1 rejects them. Decode the value first:

```python
client.messages.create(..., extra_headers={"X-Signature": signature_bytes.decode()})
```